The Claude API, Claude Platform on AWS, Microsoft Foundry, and Claude Models on Google Cloud (Anthropic managed) are the four platforms that Anthropic operates. The deprecation and retirement dates on Anthropic's model deprecations page apply to all four. Exceptions are possible: where one of these platforms has a different date for a model, the page gives that date together with the platform's name. Amazon Bedrock and Claude Models on Google Cloud (Google managed) are outside this group, because partners operate them and set their own schedules.